A toy maker doesn't want an unannounced product name used in Claude's outgoing actions. The rule fires only when the tool name, the tool group, and one argument field all match. It caught a test in claude.ai and missed the same name in Cowork.

Inference hooks (Claude Enterprise only) define the fields of a tool call frame, not the values a given tool arrives with. `tool_name`, `input` fields, and `tool_info` values can differ between Claude products and conversations, and they change over time. A rule needing several matches lets the call through when one differs or is missing.

The AI security server should scan all of `input` and deny when any one value matches. In Python:

```python
import json

hit = "skyhopper" in json.dumps(block["input"]).lower()
```

It also needs a chosen verdict for calls that match no rule. The team should log the `tool_name` and `tool_info` values received and review them regularly.